**Clone is mounted outside the base dir. How do I point the runner at it?**

*Mine is at `/volumes/warm/api`. Base dir is elsewhere.*

Use `--repository-folder` at `--capacity 1`, and pass the clone's real path:

```
--repository-folder acme/api=/volumes/warm/api
```

A Claude Code self-hosted runner (public beta on Team and Enterprise plans) then uses that clone and resets its tracked files for each session. A few conditions come with it. Each runner needs its own copy of the clone, so don't share one between runners. The copy must sit at the same path on every runner in the environment. Finally, either start each runner on a fresh copy, or, for a runner in a fixed fleet, pre-lock it to one user's account with `--lock-to-account`.